Ricardo Simmons is on call and has only a terminal. An alert says the company's Zoom Cobrowse app may be down, and he wants to test it without opening a browser.

The Cobrowse runbook in the partner-built Zoom plugin (anthropics/knowledge-work-plugins) provides copy-and-paste validation commands. They send `curl -sS -i` requests to three paths under the app's base URL, held in the variable `COBROWSE_BASE_URL`:

```bash
curl -sS -i "$COBROWSE_BASE_URL/customer"
curl -sS -i "$COBROWSE_BASE_URL/agent"
curl -sS -i "$COBROWSE_BASE_URL/api/config"
```

The expected result is that the customer and agent pages load and that the config endpoint returns valid JSON flags. After setting the variable to his app's address, Ricardo runs all three and compares each response with that expectation to see which part is misbehaving.